**Will my HTTP-level test doubles keep working on `anthropic` 1.x?**

*We fake Claude API responses with `httpx_mock` fixtures and some recorded `vcr` cassettes. I figure an error will tell me if they break.*

Don't wait for an error from the mocking tool. The `anthropic` Python SDK 1.x sends requests through `httpx2`, a maintained fork of `httpx`, so tools that patch `httpx` silently stop seeing SDK traffic after the upgrade from 0.x.

Find the affected tests ahead of time by searching for `respx`, `pytest_httpx`, `httpx_mock`, `vcr` and `MockTransport`. Each hit that stands in for SDK traffic needs an edit, and the edited test must still check something meaningful. Mocks covering `httpx` calls that your code makes to other services are unrelated to the SDK change and can stay.